**Q: The zip that Claude Desktop on 3P exports is locked to my account, isn't it? I was going to leave it on a shared drive.**

It isn't locked. The export zip file from Claude Desktop on third-party (3P) isn't encrypted, so anyone who opens it can read your data, including any passwords or API keys written in it. On a shared drive, that covers everyone who can open the file there. Keep the file private, and copy it to the new device only in a way that your organization allows. When you no longer need the file, delete every copy of it, on the old device, the new device and anywhere you stored it along the way.